# Briefing: taking stock of connectors, telemetry and training

These `GET` endpoints in the Claude API's beta Organization reference show an organization's current connectors, telemetry destinations and course enrollments. Paths begin with `/v1/organizations`.

**Connectors.** `/connectors` orders the organization's Connectors by when they were added, latest first. `/connectors/{connector_id}` fetches one, and `/connectors/{connector_id}/rbac_roles` reports, role by role, what the organization's RBAC Roles grant for it.

**Demand for connectors.** A Connector Request concerns one directory connector that members have asked for. `/connector_requests` leads with the most recently requested, and `/connector_requests/{directory_connector_id}` returns a single request. Appending `/requesters` to that path lists the members who asked, newest first. Entries there are counted per request.

**Blocked connectors.** A Connector Request Block keeps members from asking for a directory connector. `/connector_request_blocks` starts with the most recently set block, and `/connector_request_blocks/{directory_connector_id}` looks up the block on one connector.

**Telemetry.** `/telemetry_destinations` lists destinations newest first, with the option of returning only those that cover given workspaces. A `POST` to the same path is how an OpenTelemetry destination is registered for the organization.

**Training.** `/academy/enrollments` lists the Academy Enrollments of the organization's members. An enrollment shows one member's progress in one Claude Academy course.

The connector endpoints use two different identifiers. The organization's Connectors are addressed by `connector_id`, while requests and blocks are addressed by `directory_connector_id`.